# Troubleshooting: tool calls that pause or get denied in Claude Managed Agents

A permission policy decides whether a tool call runs, is refused or waits for a person. The entries below assume the recommended setting on the prebuilt toolset:

```yaml
type: agent_toolset_20260401
default_config:
  permission_policy: {type: auto}
configs:
  - {name: web_fetch, enabled: false}
  - {name: web_search, enabled: false}
```

**Symptom: most `bash` calls run at once, but one is waiting.**
This is `auto` working as designed. The server sorts calls three ways. Those it judges safe are run, and one that it cannot judge is paused.

**Symptom: a call was refused and nobody was asked.**
That is the third branch of `auto`: high-risk calls are denied.

**Symptom: a call ran that a teammate wanted to see beforehand.**
Under `auto`, a call the server considers safe goes ahead. Any tool whose calls a person must review first should carry `always_ask` instead.

**Symptom: every call to an MCP server asks for approval, even though `auto` is set.**
The `default_config` above belongs to the prebuilt toolset. An `mcp_toolset`, which holds the tools of an MCP server, defaults to `always_ask`. The recommendation is to leave it at that default.

**Symptom: the agent should stay responsive while an approval is pending.**
Turn on async tools. With them, the agent carries on working and replies to messages while its tool calls are in progress, and a pending approval holds just the call it concerns. Turning them on is the usual recommendation, with one trade-off: they can add cost. They can be switched off if that matters more than responsiveness.